**Worked example: tracing a three-document request through Claude citations**

Suppose a Messages API request to `claude-opus-5-6` contains three documents with the citations feature enabled, in this order: a PDF manual, a plain text FAQ and a custom content document holding five content blocks of release notes. These are the three formats citations supports. The request passes through three stages.

**Stage 1, providing documents.** The order fixes the document indices, which count from 0 across all documents in the request. The manual is 0, the FAQ is 1 and the release notes are 2.

**Stage 2, processing.** The API chunks the contents, and a chunk is the minimum span a citation can cover. Text extracted from the manual is divided into sentences, and so is the FAQ. The five release-note blocks are left exactly as supplied. In the manual or FAQ, a citation can therefore be one sentence, or several consecutive sentences chained into a paragraph or longer passage. In the release notes, the smallest citable unit is a whole block.

**Stage 3, responding.** The answer might come back as several text blocks. One block could state a claim about setup and list a citation with document index 0, pointing to the manual. Another could describe a recent change and list a citation with document index 2. Each block can carry its own claim and its own list of supporting citations, so a renderer should walk through all of them.